A food delivery startup protects its courier-support MCP server with Keycloak, the open-source authorization server. Its operator has allowed the hosts on the self-hosted Claude Managed Agents server and now must tell the server where to get access tokens for agents.

Workload authorization grants (beta) are configured in the settings file under `agent_identity.wag.authorization_servers`:

```yaml
agent_identity:
  # Keep your own issuer and signing key settings here
  wag:
    authorization_servers:
      - issuer: https://login.example.com
        # client_id: cma-deployment-1  # If it requires a client
        urls:
          - https://mcp.example.com/tickets
```

Each entry has an `issuer`, the authorization server's issuer URL, and a `urls` list. A `client_id` is added if the authorization server requires a client. Because the startup uses Keycloak, `urls` lists only one MCP server's full URL. The deployment's own issuer and signing key settings stay in place under `agent_identity`, and the servers need a restart afterward.